**Type switch on a response union won't compile**

*I wrote `switch animal.(type)` on a union value from an Anthropic Go SDK response, and Go complains that it isn't an interface. How am I supposed to branch on the variant?*

A response union in this SDK is a flattened struct holding the fields of all its object variants, so convert it first. If you know which variant you want, call its `.AsFooVariant()` method, where `FooVariant` stands for the variant's name. To branch across several, call `.AsAny()`, if the union has that method, and switch on the result. With an illustrative union of `Dog` and `Cat`:

```go
switch variant := animal.AsAny().(type) {
case Dog:
	fmt.Printf("dog: %+v\n", variant)
case Cat:
	fmt.Printf("cat: %+v\n", variant)
default:
	panic("unexpected type")
}
```

The `default` branch catches any type that your cases don't list.